What a Claude API customer pays and what an eval harness logs for an identical run may not match. The API bills cached tokens by exact counts from the cache breakpoints, while a harness may tally cache reads and writes its own way, and the difference can be material. Inspect the ledger's cache pricing before publishing any absolute figure, and label each tested model and effort pairing with the accounting used, known as its billing basis.